**One server definition for many tenants**

Lucía manages a reporting product where each customer group reaches its own subdomain, such as `us-cell1` or `emea-cell1`. She has been drafting a nearly identical Model Context Protocol (MCP) listing for every one, changing only the address.

URL template variables in the MCP Registry, which is in preview, remove the duplication. A remote server can mark a part of its `url` with `{curly_braces}` notation. This enables multi-tenant deployments, where a single server definition supports multiple endpoints with configurable values:

```json
"url": "https://{tenant_id}.analytics.example.com/mcp"
```

Users supply their `tenant_id` when they configure the server, and the template resolves to the right endpoint. A customer who enters `us-cell1` connects to `https://us-cell1.analytics.example.com/mcp`. Lucía describes the placeholder in the `variables` object of the same `remotes` entry in `server.json`.